Being cut off by the server's time limit does not always mean losing the chance to finish a streamed Claude response. On a Messages API request with the right beta enabled, the stream closes with a stop reason, and a resumption token in the `message_delta` event, when present, lets the client resume the stream. That beta is Resumable Messages. One caveat remains: there are cases where the server timeout produces a `timeout_error` in place of that ending.